`TUNNEL_TOKEN` appears under `environment` for the `cloudflared` service in the Compose file of the MCP tunnels quickstart (Claude Platform, research preview), and the file gives it no value:

```yaml
environment:
  - TUNNEL_TOKEN
```

The value is the tunnel's token from the Claude Console, set in the shell at an earlier step. On macOS and Linux the command is:

```bash
export TUNNEL_TOKEN='eyJ...'
```

Windows PowerShell uses this form:

```powershell
$env:TUNNEL_TOKEN = "eyJ..."
```